A warehouse software team has 300 eval cases for a Claude-powered tool that turns order emails into pick lists. Their lead objects that choosing the best round by the held-out score means that score has influenced the choice.

For large sets, roughly 150 cases or more, the eval hill-climbing workflow (`/claude-api hillclimb`) allows an optional third slice. Train remains the set whose transcripts the change-proposing analyzer reads. *Validation* is scored each round and picks the winner. *Test* is held back until the end, which yields a final number untouched by round selection.

The team adopts it because the lead specifically wants that untouched number. For most evals the extra bookkeeping isn't worth it, and the default train/test split, where test both picks the winner and supplies the headline, is the lighter choice.